Readwise is a plugin listed in the Claude marketplace at claude.com/marketplace/plugins/readwise, where it carries the tagline "Save, read, search, and learn". The plugin gives Claude access to a user's full library, which is made up of two kinds of material: Readwise highlights and Reader documents. Its marketplace page has an "Add to Claude" link and lists the tools that the plugin exposes.